Two investigators planning a drug study disagree. One wants someone to travel to every hospital and check the work in person. The other thinks much of the checking could be done remotely and asks whether every study really needs the same level of scrutiny.

The clinical-trial-protocol skill in Anthropic's anthropics/healthcare repository allows for either method or both. Its guidance for protocol Section 10.7, Clinical Monitoring, has Claude describe the monitoring approach as on-site monitoring and/or central monitoring, where central monitoring means remote review of the study data.

On the amount of scrutiny, the skill takes a risk-based approach: monitoring intensity is set by the risk level. It ties this to the FDA guidance "Oversight of Clinical Investigations — A Risk-Based Approach to Monitoring". The investigators therefore need to settle how risky their study is before deciding how heavily to monitor it.